**Two prompt variants, two sets of accuracy and cost results, and my colleague and I still disagree about whether either is good enough for our Claude ticket router. What's missing?**

Thresholds. Measuring accuracy and cost per classification yields values, but values alone don't say what counts as a good result. A proper evaluation also requires clearly established thresholds and benchmarks.

Sample ones are 95 percent accuracy out of 100 tests, and a 50 percent average reduction in cost per classification, across 100 tests, from the current routing method. Agree on numbers that suit your requirements and compare both variants against them. With thresholds in place, you can tell at scale, and on impartial evidence, which method is best for you and what changes you might need to make.